`ThinkingConfigEnabled` with a `BudgetTokens` value sets a fixed thinking budget in the Anthropic C# SDK, and its support depends on the Claude model. It is removed on Fable / Mythos 5/5.1/5.2, Opus 4.7+ and Sonnet 5+, where sending it returns a 400. On Opus 4.6 and Sonnet 4.6 it is deprecated. All of these models should use adaptive thinking, `ThinkingConfigAdaptive`, instead.

```csharp
// N is the budget in tokens. Returns a 400 on Opus 4.7+, for example.
Thinking = new ThinkingConfigEnabled { BudgetTokens = N },
```